An advisor's assistant needs a printable copy of a private-investments brief for tomorrow's meeting folder and is surprised to find only a markdown file. Under the `/alts-brief` skill in Anthropic's Claude for Financial Advisors plugin, markdown is the first-pass deliverable. A .docx or .pdf is created only if the advisor asks, because heavy formats are materially slower. The chat's close normally includes the format question, so the advisor can request the conversion there. One condition delays it. Where a same-date conflict in the data is still open, Claude is told to put that conflict's blocking question first, ahead of the rest of the close, and the format question waits for the answer. The reason is that a draft is not converted to .docx or .pdf.